Grace, an engineering manager, tells her team that anything in Claude Code's official plugin catalog was written by Anthropic. A developer points out a listing from a tool vendor, and she wants to get the picture right.

The developer has a point. Most of what the official marketplace, `claude-plugins-official`, lists comes from partners and other authors rather than from Anthropic. Tool vendors, for example, publish plugins that connect Claude Code to their services. Anthropic maintains a smaller set of its own, such as `commit-commands`, `code-review`, `feature-dev`, and the language server plugins.

The catalog changes often, so a fixed list in the team wiki will go stale. For the current contents, Grace can use the **Discover** tab of `/plugin` in a Claude Code session or browse Claude Marketplace at claude.com/marketplace/plugins.